**Textbook passage: the prompt cache as a precondition for measuring Claude costs**

In an experiment, some things are varied and others must hold steady for the readings to mean anything. An eval-driven cost-reduction search on a Claude app varies levers such as model and effort, scores quality with an eval, and compares cost. Prompt caching belongs to the second group. It is configuration, and the search does not treat it as a lever. Its health nevertheless gates the accuracy of each cost measurement, which is why it is checked first, as Step 0.

One measured case shows how a lever can disturb the cache. On the Claude Messages API, changing the top-level effort in the middle of a conversation can invalidate the cache in whole or in part. A raw-API probe on a current top-tier Claude model recorded these outcomes:

| Request type | Count | Full prefix re-billed |
|---|---|---|
| Effort switch | 3 | 3 |
| Same-effort continuation | 9 | 0 |

An experimenter who switched effort inside a conversation and then compared costs could be measuring a re-billed prefix and attributing it to the effort level.

The usage fields of API responses are the instrument for catching this. A developer should learn what a healthy cache loop looks like there, including a nonzero `cache_read_input_tokens`, so that a departure from it stands out. A fall in cache reads calls for a search for its specific invalidator, the exact change responsible. A top-level effort switch made mid-conversation is one candidate to examine.